**The session finished, so is the danger over?**

A recruiting platform notices, a few minutes after a résumé-formatting session ended, that the agent had executed a suspicious attachment. The usual `kubectl` lookup by session ID returns nothing, and the engineer assumes that everything has been cleaned up.

With self-hosted Claude Managed Agents on Kubernetes, an empty result doesn't prove that. The dispatcher, which starts sandboxes, deletes a session's sandbox minutes after the session ends, so the normal stop commands find nothing. The pod can linger as `Terminating`, and its code can keep running for up to 6 minutes on a `Ready` node. Deleting it again doesn't always end it sooner, and `--force` only hides it.

The fix is to find that pod and end its processes. `/workspace` can go with the pod, so decide beforehand whether to copy the session's files.